**`claude-api` skill updates in Claude Code 2.1.282**

The `claude-api` skill in Claude Code was updated in version 2.1.282 on September 24, 2026. On refusals, it stated that mid-stream refusals bill at normal rates and that pre-output refusals count against rate limits, and for pre-output refusal billing it linked to the "How refusals are billed" docs. On Managed Agents, it recommended `ant apply` for keeping resources as version-controlled files.